Setting `image.pullPolicy` to `IfNotPresent` is required for one kind of Kubernetes deployment of self-hosted Claude Managed Agents: one whose images are preloaded on the nodes. Make the change when upgrading from 0.16.0 or earlier, and make it in every sandbox values file (such as `cma-values.yaml`), not just one of them. Sandboxes don't start without it.